Isabel administers two Claude Enterprise organizations for sister companies. In one, uploaded add-ons get checked for harmful content although nobody remembers enabling that. In the other, where a previous admin switched the check off, nothing is checked.

Both behaviors follow the default for **Skill and plugin security scanning**, the Enterprise setting under which Claude checks third-party skills and plugins that users upload or edit for malicious content before they can run. Scanning is on by default, where available, for Enterprise organizations that haven't set it. Organizations that already turned it on or off keep their choice. The first company never set it, so the default applies, while the second keeps its earlier decision. Isabel can turn it on there from the "Policy" tab of **Organization settings > Plugins & skills**. Scanning isn't available with customer-managed encryption keys (CMEK), zero data retention (ZDR), or HIPAA configurations.